**A mount that works while empty and then fails**

An S3 folder may mount without trouble at first and, after its first file lands, fail on each sandbox start with `s3_access_denied_error`. In Claude Managed Agents on Amazon Bedrock (beta), this can happen when a role has write permission on the folder but no read permission. List and read access are needed for an `s3_mount` folder whichever mode it uses, and read access is needed for an `s3_object` file. Grant them to the sandbox's execution role, which is separate from the IAM role given in `execution_identity`.